Cutting down old messages by hand is risky with Claude Fable 5.2. Changing an earlier message invalidates the thinking blocks after it, and the default response of the Messages API is to reject the request. A developer who needs a smaller history without that error has two routes. One is compaction set up so that nothing from the earlier turns remains after the summary. The second is context editing.